**When does Managed Agents check my web tool settings, and how do I find the bad domain in a long list?**

The Claude Managed Agents API validates `web_search` and `web_fetch` settings whenever you create or update an agent. It runs the same validation when a session create or update request supplies `tools`. Anything that breaks a format rule or a limit comes back as a 400 `invalid_request_error`.

For a malformed domain, the message tells you which list it is in and its position, counting from zero:

```
allowed_domains.0: IP addresses are not supported; provide a plain hostname like "example.com"
```

Here `allowed_domains.0` points to the first item in `allowed_domains`. Replace that IP address with the site's domain name and resend the request.